How should a Claude model ID end on Amazon Bedrock? The answer follows the model. Claude Sonnet 4.6 and the models after it stop at the version number, so `anthropic.claude-sonnet-4-6` is complete. Claude Opus 4.6 needs `-v1` attached, making `anthropic.claude-opus-4-6-v1`. A dated model older than the 4.6 generation, such as Claude Haiku 4.5 on the `bedrock-runtime` endpoint, takes a longer ending after its date: `anthropic.claude-haiku-4-5-20251001-v1:0`. Those are the three Bedrock suffix patterns: none, `-v1` and `-v1:0`.